**An inline MCP server in a project agent file won't load**

A subagent in `.claude/agents/`, either the project's or an `--add-dir` directory's, may start without the MCP server it defines inline. The cause to check is trust: Claude Code wants you to have trusted the very folder that supplied the agent file. Having trusted its parent folder isn't enough. Running with `-p` or through the SDK doesn't help either, since the automatic trust those sessions get for settings-file hooks isn't accepted here. Versions earlier than v2.1.238 made no such trust check.